**If I connect Salesloft to Claude, what sort of questions can I ask, and what are the answers based on?**

The Salesloft listing on the Claude marketplace names five subjects you can ask Claude about: deals, accounts, contacts, conversations and pipeline status. A seller might ask where a particular deal stands or what came up in a conversation with an account, for example. As for the basis of the answers, the listing says they are grounded in three kinds of material: real engagement data, call transcripts and deal activity. That grounding is the listing's own claim, and it refers to the live Salesloft data that the integration lets you access inside Claude.